**Q: We roll out fixes behind feature flags. Will Claude flip them for us under the On-Call Kit?**

It won't. Anthropic's On-Call Kit never touches a flag; it writes the plan a human runs. For teams that use feature flags, Claude's proposal includes a ready-to-execute canary ramp plan that names the flag, the percentage steps, the hold time at each step, and the single metric that aborts the ramp.

The human cross-examines the proposal, chooses, and deploys, or approves a gated action. After that comes verification, which the kit calls "watch it land": Claude polls the affected metrics until they reach baseline and posts confirmation.